**Q: I've got the Slack half of the claude-quickstarts Slack × Claude Managed Agents bridge done. How does Anthropic know where to tell my server that the agent has finished?**

You register a webhook in Claude Console under Manage → Webhooks. Set the endpoint to `<url>/managed-agents/webhook`, where `<url>` is your public URL (the ngrok address in local development), and subscribe it to two events: `session.status_idled` and `session.status_terminated`. Copy the `whsec_…` signing key into `ANTHROPIC_WEBHOOK_SIGNING_KEY`.

Register the webhook in the same workspace as your Anthropic credentials. An endpoint only receives events for sessions in its own workspace, so a mismatch silently produces zero deliveries.